Get project details settles, in part, what a non-200 Delete project call left behind for a project in the new projects experience (`is_coordinated: true`). The Compliance API key used for the check needs the read scope, `read:compliance_user_data`, and must cover the project's Claude Enterprise organization. If the project comes back, it is not deleted yet. A 404 means it is usually gone, but only when a read such as List projects returned the project just before the delete. A 403, or a 404 without that earlier read, shows nothing either way.